**Four Groups, Four Uses: Anthropic's Examples for Claude Web Search**

When Anthropic announced web search for Claude in March 2025, with Claude 3.7 Sonnet as the launch model, it listed four popular ways to use the feature. Web search lets Claude look up information on the internet to inform a response. The table compares what each group examines and the outcome that Anthropic attached to it. The outcomes are Anthropic's claims about what users can achieve.

| Group | What they do with web search | Outcome Anthropic described |
|---|---|---|
| Sales teams | Analyze industry trends to learn prospects' key initiatives and pain points | Transformed account planning and higher win rates through informed conversations |
| Financial analysts | Assess current market data, earnings reports and industry trends | Better investment decisions and informed financial model assumptions |
| Researchers | Search primary sources on the web, spot emerging trends and identify gaps in the current literature | Stronger grant proposals and literature reviews |
| Shoppers | Compare product features, prices and reviews across multiple sources | More informed purchase decisions |

Industry trends appear in two rows for different purposes. A sales team studies them to understand a prospect before a conversation, whereas a financial analyst weighs them alongside market data and earnings reports.

Researchers and shoppers differ in the material they gather. The researcher's example names primary sources and looks for what the literature lacks. In the shopper's example, several sources are set side by side on features, prices and reviews.